**What's in it** lists the items in a Claude Tag bundle, a named set of access Claude takes on in Slack. A connector added under **What's in it** gets a new credential, and that credential belongs to the bundle. An admin can't pick a credential that was already added on the **Claude's connectors** tab or in another bundle.